**Q: Our team is a bit of a mix. Some of us use the SDKs, a couple of people use Claude Code, and we call different Claude API endpoints. If we switch to keyless sign-in through Workload Identity Federation, will part of that be left out?**

None of those is left out. Workload Identity Federation (WIF), which replaces long-lived API keys with short-lived tokens from your own identity provider, covers all Claude API endpoints. That coverage includes reaching the endpoints through the SDKs and reaching them through Claude Code. Your SDK-based code and your Claude Code usage both fall within what WIF supports, whichever Claude API endpoints they access.